Code Mode, the experimental Claude Code feature in which Claude makes tool calls by writing JavaScript, places two limits on resuming a session. First, a Code Mode session can be resumed only with Code Mode on. Second, once such a session has run with a Claude subscription or a Console account, it can't be resumed on a cloud provider such as Amazon Bedrock. Both limits are worth checking before turning the feature on.